**Role profiles: how work looks at Doppel with Claude**

Doppel runs a platform against phishing and other social engineering. Anthropic's case study says that everyone at the company has access to Claude and that every team uses it in some way. It describes these roles.

**The analyst.** Alerts no longer need an analyst to move them through queues, so analysts take on work that calls for human judgment. They label the hard cases that become evals (the tests used to grade detection), run investigations and red-team exercises, and write threat intelligence reports for customers. One such report used to take two to four days by hand. It now takes hours, because AI agents, some of them built on Claude, gather and synthesize the evidence.

**The engineer.** Less of the engineer's time goes to firefighting and more goes to new products. "Instead of patching one miss at a time, they're building the systems that patch themselves," says Natasha Mohanty, SVP of Engineering at Doppel.

**The salesperson.** Sales staff ask Claude to turn a narrative into a technical document. They also use it to red-team an argument, which means probing it for weak points, before the argument reaches a customer.

**The marketer.** Marketing points Claude at SEO (search engine optimization) data to find keyword and content gaps.

**Product support.** Claude answers product support questions in Slack.